**Security posture mismatches that go to Anthropic support**

Two mismatches in the Compliance API's daily Security posture check call for contacting Anthropic support a single time. In one, a lone `attested`, `changed`, `renewed`, or `cleared` activity is newer than the shown attestation's `attested_at` (row 13). A second activity from nearly the same moment makes this Expected (row 12), because storage order can vary for near-simultaneous changes. In the other, an `in_force` attestation shares its time with an `attested`, `changed`, or `renewed` activity, yet the endpoint's `status` fails to pair with the activity's value (row 14).